If a Claude Messages API request sets `thinking.display` to `"titles"` and comes back with a 400 error, a missing beta header is one possible cause. Features that have not yet joined the standard API, whether experimental features or new model capabilities, are opened by naming them in a beta header. Streaming short status lines during Claude's reasoning is such a feature. It is called thinking titles, and the single header it needs on every request is `thinking-display-titles-2026-12-01`.